**If a sub-agent's block has its closing tag, the extraction is complete, right?**

No. A closing tag does not prove that the text inside it is finished. The sample output of the Claude Cookbook recipe "Using Haiku as a sub-agent" (published March 13, 2024) contains a counterexample. The Claude Haiku 5.5 sub-agent's extraction from Apple's Q2 FY2023 earnings PDF stops mid-sentence in its Geographic Segment Performance list, right before `</info>`:

```
### Geographic Segment Performance:
- **Americas:** Declined 7.6% in Q2 ($37.8B vs. $40.</info>
```

The prior-year Americas figure is cut off, and the list never reaches Europe, Greater China, Japan or Rest of Asia Pacific. A sub-agent's extraction can be incomplete, so check how each block ends.